**Drift in Claude applications**

Drift is a slow loss of accuracy that comes as an application's real inputs change. A full eval suite knows only the inputs that were available when it was built, so CI (continuous integration) checks can stay green while Claude's answers get worse on a new input format. The remedy is to grade a sample of live traffic, the real requests the app handles, every night. Take between 1 and 5% of it, and treat that range as a starting point to tune for your own traffic.